Marta, a security engineer, is building a viewer for records of Anthropic employees accessing her company's data. She noticed a log index number on some records and added a green "tamper-proof" badge wherever it appears.

The badge claims too much. In the Compliance API feed (`GET /v1/compliance/activities`), the `anthropic_access` activity can carry `transparency_log_leaf_index`, an optional number. It is the org-scoped leaf index in the transparency log, given when the activity was ingested through that tamper-evident log. The value is an unverified lookup hint, and its presence is never evidence that the log includes the activity. Marta must verify the log's inclusion proof before treating an activity as tamper-logged, and show the badge only after that check.

Her viewer also has to handle records without the field: it is absent for activities recorded before transparency-log coverage or outside it.